**Lab notebook: timing a museum guide prototype built on Claude**

*Monday.* The prototype answers spoken questions through the Claude API and looks up exhibits with a tool. It has a second mode that prints the answer on a kiosk screen once the response is complete. We are following the definitions in `/claude-api latency-optimize`.

*Tuesday.* My timer stopped when the exhibit lookup call appeared, and the numbers looked excellent. That was wrong for the spoken mode. Time to first output (TTFT) generally ends at the first text or tool call, after any thinking, but in voice a tool call is not speech. The visitor still hears nothing. I moved the stop to the first text.

*Wednesday.* Tried TTFT on the kiosk mode too. It says little, because the kiosk does not stream, and TTFT is best when someone watches output stream. Until we add streaming there, time to last token (TTLT), the time until the full task is finished, describes what the visitor waits through.

*Thursday.* Picked which requests to report. The options are p50 (typical, half faster and half slower), p90 (the slowest 1 in 10) and p99 (the slowest 1 in 100). Nobody has mentioned slow outliers, a deadline or a target, so the default applies: the median, no target.

*Friday.* We have no eval for answer quality, so the question of how much quality may drop does not apply. Quality cannot be checked, and every timing in the report is labeled "quality not checked".